**Q: We're still on an older model, from before Claude Opus 4.8. The API didn't reject `"resumption": {"type": "enabled"}`, so I take it we're fully supported?**

Acceptance doesn't mean full support. Resumable Messages, the beta (header `resumption-2026-10-08`) that pauses an assistant turn and returns a resumption token for continuing it, are supported on the Claude API by Claude Opus 4.8 and by Claude 5 and later models. Earlier models do take a request that enables the feature, but the only point where they can pause is directly after a server tool call or a server tool result. To continue long responses that break off mid-sentence, move to a supported model such as Claude Opus 4.8 or Claude Sonnet 5.